The fingerprint command for a Claude Enterprise MCP tunnel install can miss an old certificate authority (CA) that the proxy still uses. During a leak check, add the old fingerprint from your records in either of two cases. In the first, a CA replacement failed or isn't finished, or a CA was lost, and a proxy, including one on an added host, might still serve the old server certificate. In the second, an install that has ever connected to the tunnel prints nothing, or prints a fingerprint that an Owner doesn't find under **Certificates**.